**Worked example: one reporting plan, two cloud platforms**

An engineer drafts a plan to pull Claude usage and cost data for two deployments. One runs on Claude Platform on AWS and the other on Claude Models on Google Cloud (Anthropic managed). The draft calls both endpoints of the legacy Usage and Cost API, usage and cost, with an Admin API key in each place. Each deployment needs a correction.

*Claude Platform on AWS.* The engineer removes the legacy Usage and Cost API from the plan. On this platform, the Usage and Cost Analytics API, which is in beta, is the one to use.

*Google Cloud, usage data.* The legacy usage endpoint is available, though the call is made differently. It goes through the organization-level base URL and authenticates with Google Cloud credentials in place of an Admin API key. Among the predefined IAM roles, `roles/claude.admin` alone allows the call, so the engineer requests that role for the caller.

*Google Cloud, cost data.* The legacy cost endpoint is not available on this platform. Two alternatives remain: the Usage and Cost Analytics API, or the **Cost** page in the Claude Console.

The engineer then notes that this integration is new. The Usage and Cost API is a legacy API supported for Claude Console organizations, and new integrations should use the Usage and Cost Analytics API, which offers more ways to group and filter usage and cost. The revised plan names that API for AWS reporting and for Google Cloud cost data.